A nonprofit technology lead must pick a language model for a project that will read a great many news articles, and she wants to hear how a peer made the same choice. Soomin Syd Kim, project director at Brian Impact Foundation, faced it when her team built BEES, its platform for summarizing information on potential fellows. According to Anthropic's case study, two things drew her: Anthropic's focus on safety and Claude's capabilities. One capability stood out for the foundation's workload. "Claude's long context window was significant for us because we process a lot of news articles," she said.